**Worked example: a strong seller with eleven units left**

This example follows the instructions of the content-strategy skill in Anthropic's Small Business plugin. The figure of eleven units is the skill's own illustration, and the shop is hypothetical.

An owner who sells through Shopify asks Claude for a sales brief. The skill tells Claude that a direct request like this one is handled on the spot: run content-strategy, return the brief, and do not route the owner anywhere else.

*Step 1: rank the products.* The skill regards Shopify as the best data source for anything said about specific products, so the work starts from per-SKU revenue and units, the sales of each stocked item. These numbers identify top performers and slow movers, which make up the spine of the brief. Suppose one product stands out as a top performer and becomes a candidate for the push list, the products the brief recommends promoting.

*Step 2: cross-check stock.* The skill requires this check before anything goes on the push list. Here the candidate has eleven units on hand. By the skill's reasoning, recommending it "creates a campaign that sells out in two days and disappoints everyone it reached." The product therefore stays off the push list despite its sales.

*Step 3: return the brief.* The owner receives strategic output only: what to push, what to offer and what to hold. No calendar and no assets come with it, because those belong to a different skill, `social-content-engine`.